# Decision guide: choosing a Confluence Cloud call

This guide draws on the API reference in the confluence plugin of Anthropic's claude-tag-plugins repository. Paths under `/api/v2/` belong to v2 and paths under `/rest/api/` to v1. CQL stands for Confluence Query Language.

**Adding something to the content tree**

- For a Confluence database, send `{"spaceId","title","parentId"}` to `POST /api/v2/databases`.
- For a folder, use `POST /api/v2/folders`.
- For a Smart Link (embed), send `{"spaceId","title","parentId","embedUrl"}` to `POST /api/v2/embeds`.
- To fetch or delete an existing database or folder, call `GET` or `DELETE` on `/api/v2/databases/{id}` or `/api/v2/folders/{id}`.

**Working with content types defined by an app**

- Use `GET/POST /api/v2/custom-content`, always with the required `type` parameter; `space-id` is accepted too.
- When one page is of interest, `GET /api/v2/pages/{id}/custom-content` filters by page.
- A single item is read, updated or deleted through `GET/PUT/DELETE /api/v2/custom-content/{id}`.

**Finding things**

- If the answer could be content, a space or a user, choose `GET /rest/api/search`. It takes `cql`, `limit`, `start`, `includeArchivedSpaces` and `excerpt` (`highlight`, `indexed` or `none`), and each result sits under `.results[].content`, `.results[].space` or `.results[].user`.
- If only people matter, `GET /rest/api/search/user` accepts CQL like `user.fullname ~ "jane"`.
- Every descendant of page 12345 is returned by the CQL `ancestor = 12345`.
- That page's attachments are returned by `type = attachment AND container = 12345`.
- Pages in one space with one label come from `type = page AND space = ENG AND label = "howto"`.